**An agent loop that reads only the first `tool_use` block**

Picking out the first `tool_use` block and ignoring the rest no longer works once a Claude API desktop agent is on `computer_toolset_20260801`, because one turn may request several actions. The loop needs to take each block in order, halt as soon as one fails, and still respond to the blocks it never ran. Their response is fixed wording: `Not executed: an earlier computer action in this turn failed.` If that rewrite has to wait, Claude can be restricted to a single action each turn through the tool parameters. A turn with multiple actions is known as a batch action.